**Day two of a bucket failure: report again or keep fixing?**

Yesterday a customer-owned storage bucket on the Claude API failed Anthropic's daily check. You alerted your Anthropic account team immediately, given that Sealed Safety Data might be lost when it can't reach the bucket, and you attempted a repair. Roughly a day past the time in `status.last_checked_at`, you get the bucket from the Admin API and it is still failing. No second alert is called for, since each failure is reported one time. Return to the repair, then look again about a day after the newer check time, for as long as `status.healthy` is `false`.